**Q: A colleague told me the initiating-coverage skill's template uses Porter's Five Forces for industry dynamics. True?**

Your colleague is right. The Industry Dynamics part of the report template, found in the initiating-coverage skill of Anthropic's anthropics/financial-services repository, includes a Porter's Five Forces analysis. Each force gets a rating of High, Medium or Low along with an explanation. The five are the threat of new entrants, the bargaining power of suppliers, the bargaining power of buyers, the threat of substitutes, and industry rivalry. After the forces, the template lists three key industry trends, and each trend is written up with a description and its impact.